A retail chain's nightly job copies Claude Code transcripts from staff laptops into a data warehouse. One morning the log is odd: the session list loaded normally, but every request for message content failed with 503 Service Unavailable. The company, on Claude Enterprise, uses customer-managed encryption keys, and its key was unusable overnight.

This matches how the Compliance API handles local sessions, the ones users run on their machines. Organizations with customer-managed encryption keys receive local session transcripts as usual. While the key cannot be used, the messages endpoint returns 503 Service Unavailable instead of transcript content, and session metadata is still listed.

The developer should check the key's state when listing succeeds and message requests return 503. The job can note which listed sessions still lack content and request their messages again once the key is usable.